A generated wiki or index can come out differently each time it is built, even with no edit made. If such an artifact is the thing being tuned in an eval-driven search for lower Claude costs, a score change after an edit might reflect the new build and not the edit. The search therefore measures build variance first, before ruling on any change, by rebuilding with no changes at all. This step is the no-change rebuild control, and it applies to stochastic artifacts as opposed to fixed prompts.